**Worked example: a Claude dashboard built on Anthropic Python SDK spans**

A team exports the OpenTelemetry spans that the Anthropic Python SDK emits for Messages API calls, one span per request. The feature is in beta, and attribute names may change between versions. The team wants four panels.

**Panel 1, call volume and status codes.** To isolate LLM calls, they filter on the GenAI-convention markers `gen_ai.provider.name=anthropic` and `gen_ai.operation.name=chat`. For status codes they reuse their generic HTTP dashboard, because the same spans carry standard HTTP client attributes such as `http.request.method`, `http.route`, `http.response.status_code` and `url.full`.

**Panel 2, tokens.** Suppose a Message object reports `usage.input_tokens` of 50, `cache_read_input_tokens` of 1,000 and `cache_creation_input_tokens` of 200. The span's `gen_ai.usage.input_tokens` is the sum of all three, 1,250. Adding `gen_ai.usage.cache_read.input_tokens` and `gen_ai.usage.cache_write.input_tokens` on top would give a wrong total of 2,450. The attributes `anthropic.usage.cache_creation.ephemeral_5m_input_tokens` and `ephemeral_1h_input_tokens` are already included as well. Output works the same way: `gen_ai.usage.reasoning.output_tokens` counts thinking tokens that are part of `gen_ai.usage.output_tokens`. The panel sums just the input and output totals and shows the other attributes as breakdowns.

**Panel 3, truncated answers.** An alert fires on spans where `anthropic.message.stop_reason` is `max_tokens`, which catches responses that were cut off.

**Panel 4, time to first token.** Streamed calls keep the span name `anthropic.messages.create` and add `gen_ai.request.stream=true`. Their `gen_ai.response.time_to_first_chunk` attribute gives the seconds between sending the request and the first `content_block_delta` event, and the panel plots it. The team adds a caption noting that when extended thinking streams, the first delta is a thinking delta, not visible text.